**Decision guide: keeping a website's content out of Claude web search**

When Claude uses web search, its outputs can draw on content from websites. Anthropic gives site owners control over what shows up in those outputs, and the right method depends on the kind of content and on who should still be able to reach it.

**The content no longer needs to be online.** Remove it from your site. This works for all content types, and it is the best way to ensure that the material won't appear in Claude outputs when Claude searches the web.

**The content is confidential or private.** You need to password-protect it so that only authorized users can access it. Password protection applies to all content types and also keeps the material out of Claude outputs that rely on web search. If the content already appears, it is removed from the search results eventually.

**The content should stay reachable by link.** Use the `noindex` robots meta tag, a rule that tells Anthropic's search partners not to index your content. It applies to all content types. Other web pages can still link to the content, and anyone with the link can visit it directly, but it will not appear in Claude outputs that use web search.

**The content is images or video.** Block the media files with `robots.txt` rules. Anthropic's search partners only index images and videos that their bots are allowed to crawl, so blocked files are not indexed. This method applies to images and video.

**You want to turn away Anthropic's own bots.** Disallowing Anthropic's bots is another way to block or remove a website from Claude web search. It covers all content types, and Anthropic provides separate instructions for it.